**Our backend replays the stored history verbatim on each call, Claude's reasoning included. Is that wrong for Claude Sonnet 4.5?**

Replaying it is fine. The Claude API doesn't require you to remove thinking blocks, because the model decides which ones stay in the context. Just don't assume that what you send is what gets processed.

Claude Sonnet 4.5, on platforms that still serve it, keeps only the thinking of the turn in progress by default. Once the conversation gets a user message that isn't a tool result, the API treats the request as if the earlier thinking blocks had never been in it. They take no room in the context window and aren't billed, but the prompt cache misses from the first of them. Claude Haiku 4.5 works this way too.